**Someone told me Windsurf's AI writes code 38% faster. Did I get that number right?**

The number is real, but it doesn't measure speed. The 38% figure concerns acceptance, meaning how often developers take the suggestions Windsurf's AI offers. Jeff Wang of Windsurf, quoted in Anthropic's case study on the Claude-powered coding platform, said: "Understanding the codebase and improving that technology over time led to a 38% improvement in how often developers accept our AI suggestions." He attributed the gain to Windsurf's codebase-understanding technology and its refinement over time.